"We'll hook it up Friday and disconnect if anything looks odd," says the lead developer of a travel-itinerary app. The app sends per-agency user profile IDs, which identify each end customer to Anthropic, to Claude Models on Google Cloud (Google managed), so its project must be linked to its Anthropic organization.

That trial plan doesn't work, because a platform can't unlink a Google Cloud project or AWS account by itself. The side effects need thought beforehand:

- Linking can end access that Anthropic already gave the account or project. A data retention exemption is one example.
- On Claude Models on Google Cloud (Google managed), linking can give zero data retention (ZDR) to every end customer in the project once the company accepts ZDR terms.

If the project already has access of its own, the team should ask its Anthropic account team before starting the link.